Every quarter, review season surprises Kofi. He sets a calendar reminder to start gathering evidence for his platform team, snoozes it, and ends up rushing in the final week.

A scheduled task in Claude Cowork removes the need to remember. He creates one by typing `/schedule` or by opening **Scheduled** in the Cowork sidebar. With his customized `/performance-review` skill in place, he enters:

```
/schedule Every Monday at 9am, if a new quarter folder exists under Reviews, run /performance-review for everyone in team-roster.md and write each draft to Reviews/<quarter>/<name>.md.
```

The task runs each Monday at 9:00am. When a new quarter folder has appeared under Reviews, it runs the skill for each report and writes evidence-linked drafts into that cycle's folder, so they are ready before review season opens.